**What values can I give `effort` on a Claude Managed Agents model config? A coworker's code passes an object and mine passes a string.**

Both of you are using valid forms. In the Managed Agents (beta) model config object, which is the object form of the `model` parameter, `effort` accepts a level string or an object shaped `{type: "<level>"}`. The five levels are `low`, `medium`, `high`, `xhigh` and `max`. These Python values express the same level in the two forms:

```python
model = {"id": "claude-opus-5-6", "effort": "high"}
model = {"id": "claude-opus-5-6", "effort": {"type": "high"}}
```

Because `effort` goes alongside `id` in the config object, setting it means using the object form of `model` instead of a bare model string.